**Q: After a change in a cached Claude API conversation, is the rewrite a one-time hit, or do later requests keep paying?**

It depends on whether the prefix stays put afterward. Anthropic's October 2026 Messages API test used a 101,000-token conversation with the 5-minute cache and automatic caching on Claude Fable 5.1, Claude Opus 5.5, Claude Sonnet 5.5, and Claude Haiku 5.5. After a mid-conversation system message, a top-level effort change, or 25 tokens added to the end of the system prompt, the following request read the new cached prefix. Those changes therefore cost at most one rewrite, and the system message wrote only its own text. A new status line at the front of the system prompt was different: that next request wrote everything to the cache again.